**Writing a logger whose output can be diffed pair by pair**

Finding where a conversation lost its reasoning on a preserved-thinking model, for instance Claude Haiku 5.5, involves comparing each Claude API request with the next. A logger supports this by writing all requests, in the order they were sent, and by leaving the `thinking` blocks and `signature` strings in assistant turns identical to what the API returned. It puts each request body on its own line and starts a new file for each conversation. The resulting format is the `.jsonl` capture file.